# Worked Example: Comparing an Equity Project with Two Alternatives

Suppose a scientist is planning a project meant to narrow a disparity, and works through the Optimization Function Selection reference of the scientific-problem-selection skill in Anthropic's bio-research plugin. The reference's standard frameworks are basic science, technology development and invention, and she finds that none captures her goal.

**Choosing a metric.** Phase 4 supplies four sample custom metrics. Equity is the reduction in a disparity metric × the number of people affected. The others are frugal science (how many children in low/middle-income countries gain access to microscopy), neglected disease (quality-adjusted life years saved per $100 invested) and sustainability (tons of CO₂ equivalent prevented × cost-effectiveness). She picks equity.

**Proposing it.** Following the four prescribed steps, she explains why standard metrics fall short, defines her metric clearly, sets out a two-axis value creation index (disparity reduction and people affected), and shows her score on each axis.

**Comparing.** Phase 5 holds that comparative assessment is valuable even if absolute impact is hard to estimate. She selects two alternatives, which may come from the literature or be hypothetical, and fills in the template with Low, Medium or High scores:

| Project | Framework | X-Axis Score | Y-Axis Score | Overall |
|---|---|---|---|---|
| Yours | [Type] | [L/M/H] + reasoning | [L/M/H] + reasoning | [Assessment] |
| Alt 1 | [Type] | [L/M/H] + reasoning | [L/M/H] + reasoning | [Assessment] |
| Alt 2 | [Type] | [L/M/H] + reasoning | [L/M/H] + reasoning | [Assessment] |

**Reading the result.** She asks which project would be most impactful if all three worked, which has the best risk-adjusted impact, and whether hers is the best option. If an alternative ranks higher, she must ask why she is not pursuing it. The reference allows that good reasons sometimes exist, such as resources, expertise or timing.